An auto-parts wholesaler's catalog agent copes well when five supplier spec sheets arrive: it gives each to a copy of itself. Then a new brand is onboarded with 400 sheets at once.

On Claude Managed Agents (beta), an agent that delegates independent pieces in a multiagent session should also have dynamic workflows. A workflow run handles work with many pieces, such as hundreds of documents, better than a roster, the list of subagents that the coordinating agent can call. The agent also needs a `system` prompt line saying when to start a run. In Python:

```python
agent = client.beta.agents.create(
    name="Catalog builder",
    model="claude-opus-5-6",
    system="Delegate each spec sheet to a copy of yourself. When dozens of sheets need reading, start a workflow run that reads them in parallel and combines the findings.",
    multiagent={"type": "multiagent_20261001",
                "subagents": {"type": "enabled", "predefined_agents": [{"type": "self"}]},
                "workflows": {"type": "enabled"}},
)
```